Priya runs IT for a logistics company with two hundred developers. She keeps finding personal scripts that Claude Code fires automatically on laptops, and her current fix is a wiki page asking people to delete them. She wants only the automation her team ships to run.

Claude Code has a setting for this: `allowManagedHooksOnly`. Those automatic handlers are hooks, and the key restricts hook execution to hooks the organization deploys. It is a Boolean whose only valid scope is managed settings, the configuration an organization deploys, so it does not belong in a user, project, or local settings file. Priya puts this in `managed-settings.json`:

```json
{
  "allowManagedHooksOnly": true
}
```

The key is unset by default. While it is unset, or set to `false`, hooks from every settings scope and every plugin run, which explains what she was seeing.